**TypeScript, Claude Managed Agents: `client.beta.deployment_runs` isn't resolving. And how do I trigger a deployment myself?**

TypeScript spells that resource in camelCase, so use `client.beta.deploymentRuns.list` or `client.beta.deploymentRuns.retrieve`. The form `deployment_runs.list` / `retrieve` is the Python spelling. Those two methods are the ones that deployment runs offer.

Running a deployment is a method on the deployment resource: `client.beta.deployments.run`. The complete beta set in Python and TypeScript is `create`, `update`, `pause`, `unpause`, `archive` and `run`. The counterpart of `pause` is named `unpause`.

The SDK adds the `managed-agents-2026-04-01` beta header to deployment and deployment run calls automatically. Go method names for these two resources are not yet documented, so check the Go SDK repository for them.